On a network that restricts outbound access, allowing `claude.ai` alone doesn't cover viewing Claude Code artifacts, the live web pages published from a session. The claude.ai viewer loads every artifact from a separate sandboxed origin, so the allowlist needs both entries:

```text
claude.ai
*.claudeusercontent.com
```

Network administrators should also know that an artifact may request fonts and JavaScript libraries from third-party hosts, such as Google Fonts for typefaces or cdnjs for scripts.